**I've run plenty of ad tests, and they get muddy once we start making alternate versions. How does the UGC Video Ads Skills - Automations.app plugin handle variations?**

The plugin includes a skill named `ugc-creative-variants` for this. It designs controlled variations of user-generated content (UGC) ads, and the elements that it can vary are hooks, creative angles, proof, the CTA (call to action), length or format. The Claude marketplace listing for UGC Video Ads Skills - Automations.app attaches two conditions to that work: the skill preserves production feasibility, and it preserves experimental clarity. Since the plugin is instruction-only, `ugc-creative-variants` supplies designs for the variants and does not generate the videos.